**Blank entries after several background jobs finish**

Yuki's build assistant launches a few background tasks at once. When they complete close together, her activity feed shows two empty rows followed by one long answer covering all three jobs. She suspected a bug.

This is expected in the TypeScript Agent SDK. If several background-task completions are queued together, Claude Code can answer them in a single turn instead of one turn each. Every completion still yields its own `SDKResultMessage` with `origin: { kind: "task-notification" }`. All except the last are empty results with `num_turns: 0`, delivered in order, and the last result carries the turn that answers the whole group.

```typescript
// inside the loop over query() messages
if (
  message.type === "result" &&
  message.origin?.kind === "task-notification" &&
  message.num_turns === 0
) {
  console.log("Completion answered by a later result in this group");
}
```

Yuki can collapse those empty rows and display the final result as the combined answer.